**Can I see the actual managed policy a Claude Code session loaded, from our OTel backend?**

You can see its outline, with values redacted. Set `OTEL_LOG_MANAGED_SETTINGS=1` in the `env` block of managed settings, user settings or `--settings`, or in the launch environment; project and local settings don't enable it. The `claude_code.managed_settings_resolved` event (v2.1.274 or later) then includes `managed_settings.settings`, a JSON string of setting names and shape:

```json
{"apiKeyHelper":"[REDACTED]","env":{"HTTPS_PROXY":"[REDACTED]","CLAUDE_CODE_ENABLE_TELEMETRY":"[REDACTED]"},"permissions":{"deny":["Read([REDACTED])"]}}
```

Claude Code builds it from its settings schema, so any key the schema doesn't declare is omitted. `refused` events never carry this attribute.